The Westlaw Deep Research skill, named `cocounsel-legal:deep-research`, is part of the CoCounsel Legal plugin in the anthropics/claude-for-legal repository, and its provider is Thomson Reuters. It searches Westlaw's database of caselaw, statutes and administrative decisions and returns a written research report. Using it requires a CoCounsel Legal subscription, and the MCP connector, which links Claude to the service, must be enabled for the user's account.